**Allow Claude Code metrics logging** is a Claude Console setting that may be off when the Claude Code team insights table shows "No team members found" or the Claude Code Analytics API returns no records. It is on the Console page titled **Data privacy** or **Data controls**, where an Admin or Owner needs to check it. If it's off, turn it on and allow two days for Claude Code to begin reporting usage. An organization that uses Zero Data Retention should check how metrics logging affects it before enabling the setting.